**The keyboard trio: `type`, `key`, `hold_key`**

Three members of `computer_toolset_20260801`, the Claude API computer use toolset, operate the keyboard, and all of them take `text`. `type` enters that string literally at the current keyboard focus. `key` treats it as a key or `+`-joined combination, for example `"Return"`, `"ctrl+s"` or `"alt+Tab"`, and presses it `repeat` times, from 1 to 100 with a default of 1. `hold_key` keeps the key or combination down for `duration` seconds, up to 300.

```json
{ "name": "key", "toolset_name": "computer", "input": { "text": "alt+Tab" } }
```